A backend engineer reads traffic logs between a Model Context Protocol (MCP) client and server on protocol version `2026-07-28`. The client calls a tool, the server answers without a final result, and the client sends the call again with extra data. It looks like a faulty retry loop.

This is how Sampling travels in that version. When a server needs a language model generation while processing a client request, it responds with an `InputRequiredResult` whose `inputRequests` contains a `sampling/createMessage` request. The client obtains the generation and retries the original request, placing the sampling result inside `inputResponses`. In the logs, she should therefore look for the prompt under `inputRequests` and for the model's answer under `inputResponses` of the repeated call.

Sampling is deprecated as of `2026-07-28`; existing implementations SHOULD migrate to direct LLM provider APIs, and new ones SHOULD NOT adopt it.